A dance studio manager already answers new inquiries quickly. His trouble comes later: parents ask about a class, stop writing back, and he never learns whether his second message worked. He wonders whether a tool known for drafting replies does anything about that part.

MakeBox's Claude plugin Lead Follow-Up for GoHighLevel does three things besides drafting. It finds leads that went quiet, it sets follow-up reminders, and it shows who replied.

For the studio, these cover the stages after the first answer. The manager can ask which parents in GoHighLevel have gone quiet, have reminders set for the next contact, and later ask who wrote back. As with its other drafts, the plugin sends only what he approves.